`run_tests` and `list_packages` are the two ordinary tools in Anthropic's async tool loop tutorial for the Claude Messages API. The loop runs `run_tests` in the background and answers `list_packages` right away, yet neither definition has an async-specific field. Each has only `name`, `description` and `input_schema`. The wait tool comes last in the same Python list:

```python
tools = [
    {
        "name": "run_tests",
        "description": "Run the test suite of one package. A run takes minutes.",
        "input_schema": {
            "type": "object",
            "properties": {
                "package": {"type": "string", "description": "The name of the package"}
            },
            "required": ["package"],
        },
    },
    {
        "name": "list_packages",
        "description": "List the packages in the repository.",
        "input_schema": {"type": "object", "properties": {}},
    },
    {"type": "wait_20261101", "name": "wait", "max_wait_seconds": 600},
]
```